After a harness edits earlier turns on a Claude model with preserved thinking, enforcement leads to one of two outcomes: the request fails, or the reasoning after the edit point is lost. The values `"error"` and `"drop_block"` select between them. They belong to a field whose exact name is `prefix_mismatch_behavior`, held in the `block_binding` object, which is itself nested in the request's `thinking` object and needs the beta header `thinking-binding-controls-2026-08-01`.

```json
{"thinking": {"type": "adaptive", "block_binding": {"prefix_mismatch_behavior": "drop_block"}}}
```